A student writing her first test harness for Claude jumps straight to the final score and has never actually read what the model wrote. The Claude Cookbook recipe "Building evals" (March 3, 2024) adds a step before grading: it takes a quick look at the completions. A short Python loop prints each input, its golden answer (the reference that the reply is compared with) and Claude's output together. The variable `eval` holds the test items, and `outputs` holds the replies collected for them.

```python
for output, question in zip(outputs, eval, strict=False):
    print(
        f"Question: {question['question']}\nGolden Answer: {question['golden_answer']}\nOutput: {output}\n"
    )
```

The recipe does this in both its code-graded example and its human-graded one. In the leg-counting version, the first printed line is labelled `Animal Statement` and reads `question['animal_statement']`. Grading comes only after this printout.